**Cowork (Legacy)**

Cowork (Legacy) is the label for the setup in which chat and Claude Cowork remain separate options in the Claude apps. A user keeps working this way until the account has the unified Claude experience, where the two share a single conversation. An account still on the separate setup shows both **Chat** and **Cowork** options in the message box.